An analyst named Wen asks Claude Code to query the staging database with a command-line client. The database host is on her allowed list, yet the client reports `Could not resolve host`. A test with `dig` fails too.

Allowing a host only helps programs that use the sandbox network proxy, through which Claude Code's Bash sandboxing admits or refuses hosts for Claude's shell commands. Plain `ssh`, `dig`, and most database drivers ignore that proxy. Their connections to allowed hosts fail with errors such as `Network is unreachable`, `Could not resolve host`, or `Operation not permitted`.

Wen adds a pattern that matches the command, such as `dig *` for her lookups, to the `sandbox.excludedCommands` list. A matching command can run unsandboxed, with the same access to files and hosts that she has, so she keeps each pattern narrow.